Proud of their 200 identification questions, the makers of a birdwatching research assistant published the whole set, answers included, on their blog. The assistant runs on the Claude API with web search, and the same questions serve as its eval. Nothing sensitive sits in the sandbox, so the team considers the test clean.

It is not. Ground truth, meaning the expected answers, must be unreachable by the model under test, and a model with search can reach the open web. The blog post is a leak route just like a file in the sandbox, a checked-out repo, leftover commit history or a grader prompt that the model can see.

Check all five routes. Since this assistant has search, evaluate it on questions whose answer key is not on the open web. The protection has to be structural: a prompt saying "don't look" is not a defence.